**A local server behaves differently on every laptop**

Beatriz wrote an MCP server, a program that gives Claude Code extra tools, and her teammates run it over stdio. It misbehaves on two laptops because leftover variables in those shells change its configuration. The team has been unsetting variables by hand before each launch.

Stdio MCP servers that Claude Code spawns inherit your shell environment unless told otherwise. Setting `CLAUDE_CODE_MCP_ALLOWLIST_ENV` to `1` changes that: Claude Code spawns them with only a safe baseline environment plus the server's configured `env`. Each teammate adds this to `~/.claude/settings.json`:

```json
{
  "env": {
    "CLAUDE_CODE_MCP_ALLOWLIST_ENV": "1"
  }
}
```

Since the shell environment is no longer inherited, any variable beyond the baseline that a stdio server needs belongs in that server's own configured `env`. Beatriz lists hers there before the team turns the variable on.